**`cache_control` has two possible homes on an inline tool**

`cache_control` sets a prompt cache breakpoint, and for a tool defined by value in the Claude Messages API it fits in either of two positions: on the `tool_addition` block, or within the `definition` that the block wraps. Use one position, never both. The breakpoint counts toward the request's breakpoint limit. If the definition is deferred with `defer_loading`, it can't carry `cache_control`. By-value definitions require the `inline-tools-2026-09-15` beta header.